**Q: Inviting people to our Claude Console org so they can use Claude Code. Which role do I pick?**

An admin assigns one of two roles when inviting Claude Code users to a Claude Console organization, and they differ in which API keys the user may create:

- **Claude Code** role: the user can only create Claude Code API keys.
- **Developer** role: the user can create any kind of API key.

Pick the **Claude Code** role for someone who only needs keys for Claude Code. Choose **Developer** when the person also has to create other kinds of API keys. For example, an engineer who uses Claude Code and also needs a key for a separate application would need the **Developer** role to create that key.